**A default setup for Claude Fable 5.2 calls, and where it cannot be used**

New code for Claude Fable 5.2 should start with a backup model already configured, so that a safety decline is retried inside the same Messages API call. This beta option is unavailable on Vertex AI, Microsoft Foundry and Amazon Bedrock, unlisted for Claude Platform on AWS, and rejected by the Batches API. Otherwise, add one header and the `fallbacks` field:

```bash
curl https://api.anthropic.com/v1/messages \
  -H "Content-Type: application/json" \
  -H "x-api-key: $ANTHROPIC_API_KEY" \
  -H "anthropic-version: 2026-10-21" \
  -H "anthropic-beta: server-side-fallback-2026-07-01" \
  -d '{
    "model": "claude-fable-5-2",
    "max_tokens": 16000,
    "fallbacks": [{"model": "claude-opus-4-8"}],
    "messages": [{"role": "user", "content": "Hello"}]
  }'
```